Devon administers Anthropic access for a game studio and wants one team's workspace to have its own caps on bulk jobs. His Terraform output shows two different identifiers for the same row, and he has to pick one.

He should pick the item's own `id`. In the `anthropic_rate_limits` data source of the Anthropic Terraform provider (public beta), that attribute identifies the rate-limit entry, and it is the value to pass as `rate_limit_id` to set a workspace's overrides for that rate-limit group. The other identifier, `group.id`, belongs to the group itself.

```hcl
data "anthropic_rate_limits" "batch" {
  group_type = "batch"
}

output "entry_ids" {
  value = [for item in data.anthropic_rate_limits.batch.items : item.id]
}
```

An entry's `id` is stable within an organization and differs between organizations. A value that Devon copied from another company's configuration would therefore not match his studio's entry.